**Blocking HTML preview scripts on older Claude Desktop versions**

On Claude Desktop releases earlier than v5.1231.0, stopping scripts in the Browser pane's HTML previews takes an additional key, `disableBrowserExternalNavigation`. The cost is that external browsing goes away too, and administrators should first review how the key affects Cowork and chat. From v5.1231.0 the Browser pane honors the dedicated managed setting for SSH and WSL sessions, and from v7.37095.0 the file pane honors it. That dedicated setting is `disableRemotePreviewScripts`.